**Q: I've read company reports for years, and my work depends on filings, earnings and operating numbers more than on price charts. What does Financial Datasets give Claude on that side?**

Six tools on the Claude marketplace listing for Financial Datasets fit that work:

```
get_filings
get_filing_items
get_earnings
get_kpi_guidance
get_kpi_metrics
get_kpi_non_gaap
```

The first two are named for filings, and the listing says that the plugin offers "primary-source SEC filings", the documents filed with the U.S. Securities and Exchange Commission. Earnings have `get_earnings`. The last three are named for KPIs, or key performance indicators, which the listing calls "operating KPIs"; they are split by name into guidance, metrics and non-GAAP.